**I'd love a "use your Claude account" button on my connector's signup screen. Do I have to apply for access before I can even try building one?**

No application is needed to start. The feature is called signing in with Claude, and it launched in beta on December 16, 2026. It lets your users sign up or sign in with their Claude account from your connector, app, or website.

As of that date, you could create a sign-in app in the Claude Console without requesting access. The steps run in this order:

1. Create the app in the Claude Console.
2. Test it with up to 10 test users.
3. Publish it for review.

The review comes at publishing time, so you can build and test the flow first.